**Choosing where developer traffic goes**

By default, Anthropic may route commercial customer traffic to select countries in the US, Europe, Asia and Australia, unless otherwise agreed or instructed. Developers who prefer to make that choice themselves have an option: users of Claude Developer Platform can select a traffic routing location. Two caveats accompany it. Anthropic keeps stored data in the US, and it may handle data for internal work like product support, incident response or safety-related review in countries where Anthropic or its affiliates operate.